Preparation for legal summarization with Claude, Anthropic's large language model, has two steps, and both come after the use case has been judged a good fit. The first is to determine which details the summaries should extract from each document, such as the parties or the rent terms in a sublease agreement. The second is to establish success criteria, meaning the standards against which summary quality will be judged. Both steps are completed before the summarization system is built.